"Onboard a customer who applies to Anthropic" names the steps for a special case of Enterprise Frontier Safeguards (EFS) for customer traffic (beta). It applies only if Anthropic has told a platform, a company serving Claude to customers, that those customers apply directly. In this case each customer holds their own safety data bucket and key, so a platform-held key and bucket isn't used. The platform also performs no eligibility check and doesn't mark any customer's user profile, the API record identifying their requests, as eligible.